`science_entitled_user_count` is an optional field in the Claude API's Get Activity Summaries response (`GET /v1/organizations/analytics/summaries`, Claude Enterprise plan, `read:analytics` scope). It gives the number of users who hold a Claude Science seat entitlement, granted per seat through RBAC (role-based access control), at the time of the daily snapshot. It is the top of the Claude Science funnel and does not depend on the organization-level Claude Science toggle. The value is null on group-scoped responses and omitted while the per-product breakdown is not enabled.